**Where a Claude apps gateway deployment keeps its configuration**

An administrator who needs to change a Claude apps gateway's listening address, its sign-in method for developers, the destination of its inference traffic, or its policies and telemetry has only one place to look. All four concerns live together in one YAML file per deployment, which defines everything the gateway does. By convention, that file is called `gateway.yaml`.